Before a hackathon, Dario sets up a shared repository that contains several environment files, a folder named `secrets` and a file at `config/credentials.json`. He wants Claude Code to stay out of all of them and to refrain from running `curl`.

One `permissions.deny` list in Claude Code's settings.json covers the whole request:

```json
{
  "permissions": {
    "deny": [
      "Read(./.env)",
      "Read(./.env.*)",
      "Read(./secrets/**)",
      "Read(./config/credentials.json)",
      "Bash(curl *)"
    ]
  }
}
```

The first two rules deny reads of `.env` files, the third covers the `secrets` directory, and the fourth names the credentials file. The last one blocks `curl` commands.

Dario should keep two gaps in mind. `Bash(curl *)` matches the command as Claude writes it, so `/usr/bin/curl` isn't stopped. A script that opens files itself can also still reach the denied files unless the sandbox blocks it.